The BioRender connector for Claude gives access to BioRender's library of scientific templates, which users can search. It also generates custom figures with AI. The connector's listing in the Claude marketplace calls these generated figures first drafts, so the output is presented as an initial version of a figure and not as a finished one.